Validated systems, controlled changes and complete audit trails are the practical demands placed on software that supports regulated development and manufacturing in life sciences. Anthropic's Enterprise AI Transformation Guide for Life Sciences says organizations should build for them from the start. It traces the demands to Good Practice expectations, abbreviated GxP, and, where electronic records and signatures are concerned, to 21 CFR Part 11.